One consideration before turning on risk detection in self-hosted Claude Managed Agents is the data that a check sends. Each check passes the content of every session it reviews to your inference provider, through which the calls to Claude are made. That content includes any credential that appears in a tool result within a reviewed session.